A developer at a fintech startup pastes her team's GitHub URL into a pre-import check for Claude Enterprise plugins and is told the repository doesn't exist. It opens fine in her browser, where she is signed in.

The check is `POST /v1/organizations/plugin_marketplaces/validate_repository` in the Plugins API (Claude Enterprise only), and it reads the repository anonymously. A private repository is therefore reported as not found. Validation can also report that a GitHub sign-in is needed, under the code `marketplace_repo_sign_in_required`.

For a private repository, she can upload a `.zip` of the marketplace directory to `POST /v1/organizations/plugin_marketplaces/validate_archive`. One limit remains. When a plugin's source is on GitHub but outside the repository, both endpoints read that source anonymously. A private plugin source of that kind is reported as not found by either endpoint.